A user researcher at a fitness-app company wants to go beyond summaries and look at individual customer comments: pull a handful, study their wording and sort them into categories. She is checking whether the Unwrap plugin in the Claude marketplace, which searches and analyzes customer feedback, has anything aimed at single entries. Its tool list includes four names that concern feedback entries and feedback data:

```
sample_feedback_entries
analyze_entry_text
classify_feedback_entries
query_feedback_data
```

Three of the names refer to entries and begin with the verbs sample, analyze and classify, which match the three things she wants to do. The fourth, `query_feedback_data`, refers to the feedback data. The marketplace listing shows these tools by name only, among the 24 tools it lists for Unwrap.